**Controlling token spend when no reasoning is produced**

A tool-calling service whose Claude responses contain no thinking blocks can still trade thoroughness for token efficiency. The control for that job is not limited to reasoning tokens. It reaches everything Claude outputs: the prose, the tool calls, the arguments passed to functions, and the thinking if thinking happens to be on. Because its scope is all output tokens, the presence or absence of thinking does not switch it off. In the Claude API this control is the `effort` parameter, offered on select models including Claude Sonnet 5.5 and Claude Haiku 5.5.